# Pull request: replace the tool runner with our own loop (TypeScript)

## Background

Our agent uses the browser toolset, a beta class in the Anthropic TypeScript SDK. We began from Anthropic's advanced example, in which one class, `MyBrowser`, brings together the main parts of a driver and runs under the tool runner with early start (calls may begin while the response streams). That class implements `navigate`, `screenshot` and `left_click`, along with `browserState`, the state report required of every driver (`_browser_state` in Python). `backend` is our own Playwright wrapper. The example's URL policy is only a sample, so `urlPolicy` below is ours.

## What changes

Our code now owns the conversation. It sends the driver in `tools`, reads the member calls from the response, and obtains answers from `browser.toolResult` (`tool_result` in Python).

```typescript
const browser = new MyBrowser(backend, { urlPolicy });
try {
  // inside the turn loop, after client.beta.messages.create:
  const calls = response.content.filter(
    (block): block is Anthropic.Beta.BetaToolUseBlock =>
      block.type === "tool_use" && block.toolset_name === browser.toolsetName
  );
  // answer the calls, stopping at the first failure
} finally {
  await browser.close();
}
```

## What stays the same

The URL policy remains a constructor option, `{ urlPolicy }`. The Python equivalent is `url_policy=url_policy`.

## Notes for reviewers

- The mixed naming in the filter is intentional. `toolsetName` is the driver's property and `toolset_name` is the block's field.
- Cleanup sits in `finally`, so `await browser.close()` runs however the `try` block exits. A Python port would use `with MyBrowser(backend, url_policy=url_policy) as browser:` for the same purpose.
- `toolResult` doesn't catch `ToolsetUsageError`. The SDK raises it for a call after `close`, among other cases, and it reaches our code.